Kept turns in Claude API on-demand compaction (beta `compact-2026-09-04`) are the turns that follow the `compaction` summary block unsummarized. Their thinking verifies only when three conditions all hold. First, the model handling the request can read that thinking. Second, every compaction request made since the thinking was produced ran on a model with preserved thinking. Third, `system` and `tools` remain what the compaction request had. The third condition has one exception: a tool marked `defer_loading: true` that nothing has referenced.